`False` is an accepted value for the `open_telemetry` argument of the Anthropic Python SDK's client constructor. Supplying it disables OpenTelemetry spans for the client being created, and the effect is limited to that one client. The same argument otherwise takes a dict of tracing settings, such as `tracer_provider`.

```python
from anthropic import Anthropic

quiet_client = Anthropic(open_telemetry=False)
```